**Prove your domain when editing a live Linked billing app**

**Prove your domain** can appear during an edit to a live Linked billing app only when the homepage or a redirect URI was changed. The Claude Console then examines all of the app's domains, edited or untouched, and lists any that no proven domain of the organization covers. Following such an edit, redirect URIs may live on domains other than the homepage's, provided the organization proves each one. With invoiced billing there is no domain check. This is Claude Platform OAuth beta behavior.